**`time.sleep(2)` in the stand-in deploy**

`time.sleep(2)` simulates deployment work in the Python async tools tutorial for Claude Managed Agents (beta). Two seconds can pass before the `claude-opus-5-6` agent has written the release note that the client requested mid-deploy. Raising the delay to 60 seconds gives the draft time to come first:

```python
def run_deploy(tool_input: dict[str, object]) -> str:
    time.sleep(60)
    if "branch" not in tool_input:
        raise ValueError("branch is required")
    return "Deployed to staging."
```

Create a new session for the rerun and put its ID in `session_id`.